# Design note: splitting a Claude Tag AWS connection between two administrators

A Claude Tag AWS role connection involves no stored access key. Claude signs in to an IAM role with a short-lived identity token that names the organization and the requesting agent (Claude's identity in one Slack channel), then calls AWS with the role's permissions. The role's trust policy determines which tokens get through. The setup can therefore be divided when the Claude admin and the AWS admin are different people.

**Claude side.** The console steps need an organization Owner or an admin with full Claude Tag management permission. That person opens **Claude Tag** in the admin settings sidebar, goes to **Federated agent access** (`claude.ai/admin-settings/claude-tag/federated-cloud-access`), and uses its **Cloud roles** section. They hand the AWS admin the values shown in the console and the trust policy, and connect the role once it has been created.

**AWS side.** The AWS admin creates the IAM identity provider and the role. The provider can be confirmed with this command:

```
aws iam get-open-id-connect-provider --open-id-connect-provider-arn <provider ARN>
```

A correct provider lists `sts.amazonaws.com` in `ClientIDList` and shows `identity.anthropic.com/agents` as `Url`. The absent `https://` is expected, since AWS drops it when storing the URL.

**Settled before starting.** The AWS service hosts that Claude will call have to be known before the role is connected. If Claude will work with S3 in `us-west-2`, for instance, the hosts are `s3.us-west-2.amazonaws.com` and `*.s3.us-west-2.amazonaws.com`.